# True or false: offering Enterprise Frontier Safeguards to end customers

Test yourself on five claims about offering Enterprise Frontier Safeguards (EFS) to your own customers, known as end customers. Each offering is classified as promptable or non-promptable. A user profile is the profile whose ID you send on a request to attribute it.

**1. "Classification only affects the number of user profiles."**
False. It decides two things for each offering: which end customers you can serve with EFS, and how many user profiles you need.

**2. "A company has one classification for everything it sells."**
False. The classification applies offering by offering, and a single product can include both kinds.

**3. "An end customer who isn't eligible for EFS has to be turned away from a promptable offering."**
False. You can't serve them with EFS, because a promptable offering serves only eligible end customers that way. You can still serve them under standard data retention and human review.

**4. "A non-promptable offering on Claude Platform on AWS can create its user profiles right away and sort out requirements later."**
False. Claude Platform on AWS is among the cloud platforms where the order is reversed. For a non-promptable offering on any cloud platform, ask your account team which requirements apply before creating a single user profile.

**5. "A ban on a shared user profile can hit end customers beyond the one whose requests prompted it."**
True. On Claude Platform, one profile marked as non-promptable can cover a non-promptable offering's end customers, except those who store their own safety data and review their own Safety Cases, who each get a separate profile. A restriction or ban on the shared profile affects everyone it covers.